A team lead is drafting an onboarding checklist for developers who will build self-running code agents, some in TypeScript and some in Python. Her draft has a step telling everyone to install Claude Code separately before anything else, and she wonders whether it belongs there.

For most installs of the Claude Agent SDK, that step can go. Both the TypeScript SDK and the Python SDK bundle a native Claude Code binary, so installing `@anthropic-ai/claude-agent-sdk` or `claude-agent-sdk` is usually enough.

Her checklist should still note the exceptions, because some installs end up without a binary. In Python, this happens when pip installs the source distribution rather than a platform wheel, as on ARM64 Windows; those developers install Claude Code natively. In TypeScript, it happens when npm optional dependencies are skipped; those developers reinstall without skipping them, or install Claude Code natively and set `pathToClaudeCodeExecutable` to its path.